**Can I list only the sessions that one deployment created?**

You can, with the `deployment_id` query parameter. On the Claude API's List Sessions endpoint (`GET /v1/sessions`, Managed Agents beta), `deployment_id` is an optional string that limits the results to sessions created by the deployment with that ID:

```bash
curl "https://api.anthropic.com/v1/sessions?deployment_id=$DEPLOYMENT_ID" \
    -H 'anthropic-version: 2026-10-21' \
    -H 'anthropic-beta: managed-agents-2026-04-01' \
    -H "Authorization: Bearer $ANTHROPIC_API_KEY"
```

Set `DEPLOYMENT_ID` to your own deployment's ID first. This filter is separate from `agent_id`, which selects by the agent a session was created with. Archived sessions stay out of the results unless you also add `include_archived=true`.